**I reconcile every actor in Claude's usage analytics against our own list of service accounts, and one `svac_...` ID never matches. Should my script treat that as a deleted account?**

Not automatically. The Usage and Cost Analytics API (beta) attributes token usage from some Claude Managed Agents sessions to a service account that Anthropic manages, with an ID of the form `svac_...`. That account isn't listed alongside the service accounts your organization creates, so a lookup against your own list won't find it.

Check `api_key_id` on the same rows, because this usage reports `api_key_id: null`. If your organization runs Managed Agents sessions, the unmatched actor can be this Anthropic-managed account. The attribution covers some sessions only, so don't assume it captures all Managed Agents usage.